Remote Control, which lets the Claude app for iOS and Android drive a Claude Code session on your computer, needs that computer to be on, with Claude Code or the Desktop app running. If the machine will be off while you work from your phone, use a cloud session or a project. Both are in the cloud: a cloud session runs on cloud infrastructure, and a project is a conversation where Claude coordinates parallel threads of work.